**Q: Someone told me there's a Code w/ Claude talk about bringing an old online game back to life. Which game was it, and how big was the team?**

The session is "Era Online: Resurrecting a 1999 MMORPG with Claude Code", part of Code w/ Claude 2026. Its subject is Era Online, an MMORPG (massively multiplayer online role-playing game) from 1999 that was written in Visual Basic 6. The team was as small as it could be: the session description credits "One person (plus Claude)" with resurrecting the game. As the title says, the tool used for the work was Claude Code.